Tool selection in the MCP connector (beta) of the Claude Messages API rests on two things: what each tool is called and how it is described. When a request exposes many tools from remote Model Context Protocol (MCP) servers, a supported model such as `claude-opus-5-6` chooses among them from that information. Descriptions that are clear and specific make the choice more accurate.